**What's the exact beta header value for Linked billing, and where's the line on when to send it?**

The value is `user-profiles-billing-2026-10-01`. Linked billing is available on the Claude API in beta, and the rule depends on one thing: whether the request sends `billing_policy`. A request that includes `billing_policy` needs the beta header. A request without `billing_policy` doesn't need it, even when it comes from the same app. If your code builds both kinds of request, attach the header in the same place where you add `billing_policy`, so the two always travel together.